**Q: Before Claude digs through our old incidents for oncall-kit, I get to choose what it reads. Is that correct?**

Correct. Before reading anything in Phase 1 (Mine), the `oncall-setup` skill in Anthropic's oncall-kit repository has Claude ask a single scope question that doubles as the consent question. The message names exactly what will be read: pager incident history, incident threads and alert traffic in the named bound channels, and any postmortem docs you point to. It offers a 30, 60 or 90 day window and asks for exclusions, such as a channel, a specific incident or a time range. Claude is instructed to honor exclusions absolutely, not to quote individuals or read unnamed channels, and to report what it actually covered if retrieval falls short of the agreed window.